**When do Claude's usage limits reset, and does buying credits move that?**

Most paid Claude plans have two limits: a session limit that resets every five hours and a weekly limit that resets once a week. Verified Ultra accounts are an exception, as they have no five-hour limit. Max and Ultra plans add a separate weekly limit for Fable, which also resets once a week. Usage credits, the pay-as-you-go option on Pro, Max and Ultra for continuing past included usage, leave all of this timing unchanged. Whether or not you're running on credits, each limit resets on its usual schedule.